Engineers working on shared code often want to know which files Claude Code intends to modify before it changes anything. Claude Code can lay out that list of files first, while the code is still untouched, which makes it reassuring to use on code that matters to other people. To get this behavior, press Shift+Tab until you see "plan". The feature is called plan mode.